**Priority Tier status for `claude-opus-5-6`**

Priority Tier is unavailable with Claude Opus 5.6; the model doesn't support it. The point matters to organizations migrating from Claude Opus 4.8, Claude Opus 4.7, Claude Opus 4.6, Claude Opus 4.5 or Claude Opus 4.1. If such an organization has a Priority Tier commitment, capacity for Claude Opus 5.6 needs its own, separate plan.